A team behind a podcast hosting service wants Claude to add docstrings and README files across its code base, and the lead developer needs a work plan. The Claude API's text editor tool (`str_replace_based_edit_tool`) suits documentation generation. It runs client-side, so the team writes the code that touches files. The implementation has four steps:

1. **Build helpers.** Create functions for reading, writing and modifying files, and consider backup functionality for recovering from mistakes.
2. **Write a handler.** One function processes Claude's tool calls according to the command type: `view`, `str_replace`, `create` or `insert`.
3. **Add security measures.** Validate file paths to prevent directory traversal, back up before changes, handle errors gracefully and check permissions.
4. **Process responses.** Extract each `tool_use` block, which is Claude's request for a file operation, run it through the handler, and return the outcome in a `tool_result` block.